No switch has to be flipped to get the Claude Console's session viewer, the tool for inspecting what an agent did: for Claude Managed Agents it is always on. It remains a beta feature whichever model the session uses, on Claude Platform on AWS as well as on the Claude API. Managed Agents itself does need a beta header, namely `managed-agents-2026-04-01`.